`trial_header()` and `trial_row(label, trial, res, note="")` are Python helpers in the Claude Cookbook's "Cost Optimization on the Claude API" notebook. The first prints the column titles, and the second prints one line per eval trial. The columns are config, trial, pass/n, requests, $ / task, $ / 10k tasks and misses. The 10k figure is the per-task cost times 10,000, and the misses are joined into a comma-separated list.

```python
def trial_row(label, trial, res, note=""):
    """res: one trial dict — {"correct", "n", "per_task", "turns", "misses"}"""
    misses = ", ".join(res.get("misses") or []) or "—"
```